**Pass rate on our Claude classification eval jumped right after a teammate added worked examples to the prompt. Should I be suspicious?**

Check where the examples came from first. Few-shot examples (sample inputs with answers, placed in the prompt) are often assembled by copy-pasting from the golden set, which is the collection of cases and expected answers you grade against. That is a common cause of label leakage: the expected answer, or a near-paraphrase, is visible to the model being tested.

Compare the examples with your graded cases, looking for reworded answers as well as exact matches. Then widen the search, because few-shot examples are only one route. An expected answer can also leak through the prompt itself, the system message, a tool description or a file that an agent can read.